Small orders exports from an online shop's Claude connector arrive without trouble, but the full order history never does. The backend engineer finds that his file store ignores requests for a slice of a file and always sends everything.

Downloads from a connector's MCP server run on the File Uploads and Downloads extension (`io.modelcontextprotocol/files`), which is experimental and works for connectors added from the Connectors Directory. The storage behind a download must answer two kinds of request. A `GET` for a whole file gets status `200` and the whole file. A `GET` with a `Range` header gets status `206`, exactly the bytes that the header asks for, and a `Content-Range` header.

Storage that can't serve parts should respond with `200` and the whole file. That fallback has a cost: a file too large for one request then can't be fetched. The engineer adds range support so the large export can arrive.